**Q: Invites to our Claude Team account went out. When do I follow up, and how can I tell who's actually using it?**

Give it a week, then do two checks. Open Organization settings > Members and resend any invitation that is still pending; those pending invitations are already holding purchased seats. Next, open Analytics, which you reach from your user menu, to see who has started using Claude. The same follow-up applies if you administer an Enterprise plan. While you're at it, put a 90-day reminder in your calendar to review your organization's AI use policy so that it stays current.